An agency owner, Rashid, wants to see what each client project's agent session has cost so far. His developer multiplies token counts by prices kept in a config file and has to keep that file current.

Claude Managed Agents (beta) puts a cost figure on the session object, which Create Session (`POST /v1/sessions`) returns. `usage.list_cost` is the cumulative cost of the session across all turns, priced at public list rates. Its type is `BetaMonetaryAmount`, an object with an `amount` written as a string and a `currency`:

```json
{
  "usage": {
    "list_cost": {
      "amount": "2500",
      "currency": "USD"
    }
  }
}
```

The field is absent until cost tracking is available for the session, and its type also allows null. Rashid's report should show a missing `list_cost` as not yet available instead of treating it as zero, and should label the figure as list pricing.